Hanna manages e-commerce for an outdoor gear brand that ships to several countries. A jacket sells well in one market and barely shows in another, and she needs to see both where it is blocked and what its ads earn.

The listing for Windsor.ai for Shopping Feeds, a Claude marketplace plugin, describes both views. It says the plugin shows which products are disapproved or demoted and why, along with product status by country and destination. It also shows spend, revenue and ROAS (return on ad spend) per product in Google Shopping and Performance Max, Microsoft Shopping and Meta catalog ads, next to free listing clicks.

With the plugin added, Hanna can check the jacket's status country by country, read the reason for any disapproval, and compare paid results for that product with its free listing clicks.